Passing Zoom's webhook URL validation challenge takes two returned values. One is `plainToken`, read from `payload.plainToken`, and the other is `encryptedToken`, computed by hashing that token with the webhook secret. Both must be returned exactly. The challenge arrives as `event = endpoint.url_validation`, and handling it is step 3 of the Webhooks 5-Minute Preflight Runbook in the Zoom plugin of Anthropic's knowledge-work-plugins repository.